**Cents, very large amounts and a short delay**

Can a customer limit an app to $49.50? Not in the Claude Console, which takes whole dollars only. Can they enter a very large number? Yes, for a live app, which faces no practical maximum. What about zero? $0 USD is permitted, is the lowest value, and blocks all requests. Is an update instant? It needs about a minute. All four answers describe the spend cap in Linked billing, Claude Platform's beta for billing an app's requests to a customer's organization.